An essay feedback tool for a writing course needs one value from Claude's response that the typed message in its version of the Anthropic Rust SDK (beta) doesn't expose. The developer wonders whether the project has to wait for a new release.

It doesn't. A response field that the SDK has no type for can be read by converting the response to JSON with the `serde_json` crate. Install the crate first:

```bash
cargo add serde_json
```

Then pass the message to `serde_json::to_value()` and index the result by field name:

```rust
let message = client.messages().create(params).await?;
let fields = serde_json::to_value(&message)?;
println!("{}", fields["new_field"]);
```

The name `"new_field"` stands in for the field that the tool wants. If the response contains no field of that name, the lookup gives null, so the feedback tool should check for null before using the value.